An organization gets a new service account through POST /v1/organizations/service_accounts, which the Anthropic Go SDK wraps in the beta method `client.Beta.Organization.ServiceAccounts.New`. A GET request to that same path lists the service accounts, and its wrapper is the beta method `client.Beta.Organization.ServiceAccounts.List`, whose result is a `*pagination.PageCursor[anthropic.BetaServiceAccount]`. Each call takes a `context.Context` (`ctx` below) and its own params type, and `client` stands for the SDK client.

```go
// newParams is an anthropic.BetaOrganizationServiceAccountNewParams
account, err := client.Beta.Organization.ServiceAccounts.New(ctx, newParams)

// listParams is an anthropic.BetaOrganizationServiceAccountListParams
page, err := client.Beta.Organization.ServiceAccounts.List(ctx, listParams)
```